ClassDojo, an education company that builds AI teaching assistants, evaluated multiple AI models before selecting Anthropic's Claude. Anthropic's case study of ClassDojo reports that the selection rested on three factors considered critical for educational applications: tone, accuracy and safety. The study does not name the other models or the Claude version that ClassDojo evaluated.